A portfolio generator needs each run to head somewhere visually new, but setting `temperature` on Claude Sonnet 5 returns a 400 error. The recommended substitute is to break the model's default style by handing the decision to the user. The prompt asks for four distinct visual directions tailored to the brief, each given as bg hex, accent hex, typeface, and a one-line rationale, and has the model implement only the one the user picks. This is the approach of proposing options before building.